Vague tool names, poorly documented parameters, unclear required versus optional inputs, inaccurate descriptions, execution failures and outputs with too many tokens are all problems that an agent can report after using a tool. The tool evaluation notebook in the Claude Cookbook, dated September 10, 2025 and written in Python for `claude-sonnet-4-6`, has its system prompt ask the agent for constructive comments on these points. Each proposed improvement has to be concrete, actionable and paired with the reason it would help. The agent wraps this critique in `<feedback>` tags.